**The `verification` envelope in MCP webhook delivery**

A `verification` envelope reaches the webhook receiver on a first webhook subscribe in the MCP Events extension, and it names a subscription `id` that the receiver has not yet seen. The non-normative SDK guidance of SEP-3415 (created 2026-10-05) has the receiver try the registered secrets that have no `id` yet. If one of them verifies the envelope, the receiver echoes the challenge and binds the `id` to that secret. The receiver does not pass the envelope on to the client SDK.